Mechanics at a garage want the last six exchanges with their engine-diagnostics assistant kept word for word, with older talk summarized by the app. On Claude Mythos 5.1, requests fail or lose reasoning after each summary.

Preserved thinking explains it: the Claude API checks each `thinking` block against every message that preceded it, and the client's summary has replaced those messages. A product that keeps such a verbatim tail after client-side compaction strips the `thinking` and `redacted_thinking` blocks from the retained turns. Text and tool calls stay as they are.

A rolling keep-last-N design gives up the tail's reasoning at every compaction, so the cost is worth measuring against `drop_block`, the setting under which the API drops failing reasoning and keeps serving. Where the beta `compact-2026-09-04` is available, on-demand compaction offers an append-only form of keep-tail compaction as another scheme to measure.